`load_dataset`, imported from the Python `datasets` package (version 2.16.1), fetches the knowledge data in the Claude Cookbook tutorial "Claude RAG agents with LangChain v1" (March 14, 2024). The `split` argument limits the result to the first 20,000 rows of the training split:

```python
from datasets import load_dataset
dataset = load_dataset("jamescalam/ai-arxiv2-chunks", split="train[:20000]")
```

If the Hugging Face token `HF_TOKEN` is missing, a warning appears and loading continues, since authentication is recommended but optional for public datasets.